**Retiring an organization plugin**

When an organization no longer wants to offer a plugin that it deployed by directory to Claude Desktop on 3P, the administrator should check which app version users run. On 1.46388.1 or later, each user's installed copy is unregistered at the next sync, meaning the next launch or session start. On earlier versions, users keep their copy even after the plugin is withdrawn. The withdrawal itself is one step: remove the plugin's folder from the system-wide `org-plugins/` directory.